**Q: Finance is nervous that raising our coding agent's output limit from 16k to 64k will quadruple the bill. Will it?**

It didn't quadruple for any model in Anthropic's repository-task benchmark, though the increase depended heavily on the model. Going from a 16,384-token to a 64,000-token output cap, cost per attempt rose from $3 to $4 USD for Claude Opus 5.5 at `medium` and from $6 to $19 USD for Claude Fable 5.2 at `high`, both at list prices. For Claude Fable 5.1 at its default effort, it rose from $8 to $13 USD, priced as a customer is billed with a 5-minute prompt cache.

These are costs per attempt, solved or not. Opus 5.5, for example, also went from solving 57.6% of tasks to 75.6%.